`TaskUpdate` is the Task tool call that changes an existing todo in a Claude Agent SDK session, and a progress tracker treats it in three ways. With `status: "deleted"`, the task leaves the tracker's map. With an ID the map does not contain, the call is ignored. Otherwise the new `status` and `activeForm` label are copied onto the stored task. This TypeScript sits inside a tracker class method, with `taskId` already read from `input`.

```typescript
if (input.status === "deleted") {
  this.tasks.delete(taskId);
  this.displayProgress();
  return;
}
const task = this.tasks.get(taskId);
if (!task) return;
if (input.status) task.status = input.status;
const active = input.activeForm ?? input.active_form;
if (active) task.activeForm = active;
this.displayProgress();
```